Transcript pages fail with 503 Service Unavailable while session lists and metadata lookups carry on normally: in the Compliance API for Claude Enterprise, that is what happens to local sessions (those on users' machines) when the key protecting their transcripts cannot be used. The messages involved are not reported as `not_captured`. This applies to organizations whose transcripts are encrypted under their own key, and it lasts as long as that key is disabled, revoked, or out of reach. The feature is customer-managed encryption keys; with a usable key, transcripts come back in the ordinary way.